**Decision guide: picking a deployment path for an MCP tunnel on Claude Platform**

MCP tunnels (research preview) let Claude reach private Model Context Protocol (MCP) servers through a tunnel stack, made of cloudflared and Anthropic's proxy, that runs inside your network. Work through these questions before installing it.

**Is this your first tunnel?** Begin with the quickstart, which pairs Docker Compose with a sample MCP server. It is the shortest route to a working tunnel, and it is worth running locally before you configure production.

**Where will the stack run?**

| Target | Use |
| --- | --- |
| Kubernetes cluster | The Anthropic Helm chart |
| Single host (VM) or local testing | Docker Compose |

**How will setup authenticate?**

| Situation | Use |
| --- | --- |
| You have an OIDC identity provider, such as a Kubernetes cluster, cloud IAM, or SPIFFE | Programmatic access through Workload Identity Federation |
| You have no such provider, or you are testing | Manual credentials |

**Where will Claude call the servers from?** A tunnel becomes active when it has an active CA certificate and its stack is connected. From then on, Claude Managed Agents and the Messages API can both reach the upstream servers. Tunnels created through the Claude Console do not show up as connectors in claude.ai, so that surface needs a separate MCP tunnel in Claude Enterprise.

**Which federation scope does the caller need?** Programmatic setup uses a federation rule with the `workspace:manage_tunnels` scope, and that scope gives no access to the Messages API. An application that calls tunneled servers through the Messages API with a Workload Identity Federation token needs `workspace:inference` or `workspace:developer` on that token.